`artifactsDeviceAccessEnabled` and `artifactsEmbeddedVideosEnabled` are boolean Claude Desktop managed configuration keys listed under v20.3155.1 (2026-12-24), a listing that also covers 20.3155.0, published earlier the same day. The first allows artifacts to use devices, and the second allows embedded videos in artifacts. Those names are the MDM keys for plist or registry deployment. In JSON for local-file or bootstrap remote configuration, they appear as:

```json
{
  "artifacts": {
    "deviceAccessEnabled": "<boolean>",
    "embeddedVideosEnabled": "<boolean>"
  }
}
```